# How to turn a variance request into a Claude skill

A skill is a written procedure that Claude follows for one task. After Claude has produced variance commentary that you trust for one cost center, saving the request as a skill lets you rerun it for any other cost center. These steps assume that you work in a Claude project, which holds your template and your budget-vs-actuals exports.

**1. Ask for the skill.** Stay in the chat that produced the draft and send:

```
Save this request as a skill called variance-commentary. It should ask which cost center, month, and export to use, and keep the rest of this request as it is. It should not send or post anything.
```

**2. Save it** when Claude finishes. If skills are off for you, hold on to your first message and reuse it instead.

**3. Know what it does.** In this example, the original request used a threshold of 10% or $10,000, and the resulting skill has four steps:

1. Ask which cost center, month, and export to use.
2. Explain every variance over 10% or $10,000, and cite the export row for each figure.
3. Mark open items "To confirm," and list assumptions at the end.
4. Do not send or post anything.

**4. Test it once.** Start a new chat in the same project, type `/variance-commentary`, and give it the cost center and month that you used originally. Compare the new draft with the first one.

**5. Use it next month.** When the next close is done, add the new export to the project and run the skill again.